**When the default starting model is not the obvious pick**

Claude Opus 5.6 is the model to start with for most workloads, yet a particular project may care more about price or response time. Deciding among Claude models means setting three considerations against each other: how much the model costs, how fast it responds, and what it is capable of. Guidance on weighing them is at https://platform.claude.com/docs/en/about-claude/models/choosing-a-model, the Claude Platform page named "Choosing the right model."